# Worked example: reading one spend limit increase request

The Claude API's List Spend Limit Increase Requests endpoint (`GET /v1/organizations/spend_limit_increase_requests`, a beta organization endpoint) returns request objects that nest several smaller objects. This walkthrough reads the endpoint's example response from the outside in.

**The outer object.** Its `type` is `"spend_limit_increase_request"` and its `status` is `"approved"`. It also has `id`, `created_at`, `resolved_at`, `period` (here `"daily"`) and `resolution` (here `{"type": "decision"}`), along with the nested `actor`, `resolved_by` and `spend_summary`.

**The people.** Both `actor` and `resolved_by` look like this:

```json
{
  "deleted": true,
  "email_address": "email_address",
  "name": "name",
  "type": "user_actor",
  "user_id": "user_01WxYzAbCdEfGhJkMnPqRsTu"
}
```

`deleted` is the only boolean there, and `user_id` is a `user_...` ID.

**The spending figures.** Apart from its own `actor` object, the `spend_summary` contains:

```json
{
  "amount": "50000",
  "auto_raise": {
    "expires_at": "2019-12-27T18:11:19.117Z",
    "reverts_to": {"amount": "50000", "type": "amount"},
    "spend_limit_increase_request_id": "spend_limit_increase_request_id"
  },
  "currency": "USD",
  "period": "daily",
  "period_to_date_spend": "12050.5",
  "scope": {"type": "user", "user_id": "user_01WxYzAbCdEfGhJkMnPqRsTu"},
  "source": {"type": "user", "user_id": "user_01WxYzAbCdEfGhJkMnPqRsTu"},
  "spend_limit_id": "spend_limit_id"
}
```

Three details matter to a parser. The quotation marks around `"50000"` and `"12050.5"` show that `amount` and `period_to_date_spend` arrive as strings. The name `period` occurs twice, once on the request and once in the summary. Finally, `scope` and `source` use the type `"user"` in this example, which differs from the `"user_actor"` type on the actor objects.